The token is valid, the session opened cleanly, and yet a secondhand bookstore's assistant is refused by the distributor's catalog service as if it had sent no login. The developer stored the token under `https://books.example.com/v1/mcp`, while the agent declares `https://books.example.com/v2/mcp`.

In Claude Managed Agents (beta), credentials for Model Context Protocol (MCP) servers live in a vault, a registered collection of credentials, and are matched by URL. A credential's `mcp_server_url` has to refer to the same server as the `url` in the agent's `mcp_servers` entry, and a different path prevents a match. The mismatch does not make session creation fail. With no matching credential, the connection is attempted unauthenticated. The catalog requires authentication, so the session reports `mcp_authentication_failed_error` in a `session.error` event. The fix is a vault credential whose `mcp_server_url` uses the `/v2/mcp` address. On Amazon Bedrock, AgentCore Gateways replace server URLs.